An onboarding specialist at a brokerage opens each new client's paperwork, reads out the details, and ticks them off against a table of rules kept in a second window. With dozens of files waiting, she asks which Claude tool handles this kind of reading and checking.

The operations plugin does. It is an add-on in Anthropic's financial services plugins for Claude, and it parses KYC (know your customer) documents and checks them against a rules grid, a table of rules like the one she works from. To get it, the Financial Services marketplace must first be added to Claude. On the Plugins page she then adds the financial analysis core plugin, which comes first because it provides shared tools and data connectors used by all the other plugins. After that she selects the operations plugin and Add.